A sign-in proxy or load balancer placed in front of Claude Code's self-hosted Agent Proxy may add headers that identify a user, with `X-Forwarded-User` as a typical case. Such headers should be removed before the request is forwarded, and the Agent Proxy does that for any additional header you name. Write the names separated by commas, ending a name with `*` to treat it as a prefix, and put the list in the environment variable `SELF_HOSTED_AGENT_PROXY_STRIP_HEADERS`.

```bash
export SELF_HOSTED_AGENT_PROXY_STRIP_HEADERS=X-Forwarded-User
```